**Worked example: from a sales workbook to a slide deck with Claude for M365**

An analyst has a workbook of quarterly sales and needs slides for a team meeting. She uses Claude for M365, the Claude-powered add-ins for Microsoft 365 apps.

*Step 1, in Excel.* With the workbook open, she chats with Claude about it: "Add a pivot table of sales by region, then chart it." Claude for Excel is suited to this request because pivot tables and charts are among the things it can read and write, along with cells, formulas, and formatting. She follows up by asking Claude to read a totals formula and to tidy the formatting of the header row.

*Step 2, in PowerPoint.* She opens a deck built on her team's usual template and asks: "Make slides covering the regional results we just worked on." Claude for PowerPoint generates slides using a person's existing templates, and it can also read and edit slides that are already there. She asks it to shorten the text on one of them.

*Why step 2 can refer back to step 1.* Conversation state is shared among Claude for Excel, PowerPoint, Word, and Outlook. What happened in Excel therefore informs the actions Claude takes in PowerPoint.

Throughout the task she did three things that Claude for M365 is built for: she talked with Claude about the file she had open, had it read and edit content, and moved work from one Microsoft 365 app to another without leaving the app.